**Which repository a Slack-delegated task runs on**

The repository for a coding task started from Slack is selected automatically, and the candidates are the repositories that the user has authenticated to Claude Code on the web. To pick among them, Claude relies on recent messages in the Slack channel and thread, which also serve as input to the coding session. Anthropic described this behavior when it announced the Claude Code and Slack integration on December 8, 2025.